`mcp_servers` in `client.beta.agents.create()` declares the MCP servers that a Claude Managed Agent (beta) uses. For GitHub, the entry has type `url`, the name `github` and the URL `https://api.githubcopilot.com/mcp/`, with no auth included. An `mcp_toolset` entry in `tools` refers to the server by name and sits next to the `agent_toolset_20260401` toolset. In TypeScript:

```ts
const agent = await client.beta.agents.create({
  name: 'GitHub Agent',
  model: 'claude-opus-5-6',
  mcp_servers: [
    { type: 'url', name: 'github', url: 'https://api.githubcopilot.com/mcp/' },
  ],
  tools: [
    {
      type: 'agent_toolset_20260401',
      default_config: { enabled: true, permission_policy: { type: 'auto' } },
      configs: [
        { name: 'web_fetch', enabled: false },
        { name: 'web_search', enabled: false },
      ],
    },
    { type: 'mcp_toolset', mcp_server_name: 'github' },
  ],
});
```